**Can my agent buy a three-person consensus on Countersignatory instead of one person's answer?**

Not yet. Consensus of 3 or 5 is one of the Countersignatory markets that are not yet live, along with named-expert Countersign and notarisation. Those markets can be quoted but not bought, so an agent can get a price for one without being able to purchase it. To signal that you want such a market, call the `countersignatory_register_interest` tool, which records demand for the markets that haven't gone live. What Countersignatory, a plugin in the Claude marketplace, sells today is Check (`check.general`), an answer from one screened human for $1.25 at a 24-hour deadline.